Someone told Helen, a retired nurse who uses Claude to organize her family history research, that she should move her chats to Claude Sonnet 5.5. She has hunted around the screen for a setting and can't find where to do it.

The control sits inside the chat itself. In a Claude chat, the model name appears next to the send button, and switching takes two steps:

1. Click the model name next to the send button.
2. Choose a model, or click "More models" to see additional options.

If Sonnet 5.5 isn't among the first choices she sees, "More models" is the place to look. She can do this at any point in a chat, and the new model applies from Claude's next response.